**Manuals load, but the parts lookup is refused**

Mechanics use a repair assistant that reads a carmaker's manuals at `docs.example.com`. It cannot open the parts lookup at `api.example.com` or the recall notices at `example.com`, even after someone added `www.example.com` to the permitted sites.

Claude Managed Agents matches `allowed_domains` and `blocked_domains` entries for `web_search` and `web_fetch` downward only: an entry covers its own host and that host's subdomains.

| Entry | Covers `example.com` | Covers `api.example.com` |
| --- | --- | --- |
| `docs.example.com` | No | No |
| `www.example.com` | No | No |
| `example.com` | Yes | Yes |

A leading `www.` is an ordinary subdomain, and `www.example.com` and `example.com` count as different entries. Listing the bare `example.com` covers both, along with the manuals and the parts lookup. Capitalization is not the cause of the refusals, because hostnames are compared without regard to case.